# Message Batch visibility follows the Workspace

Message Batches created with Claude's Message Batches API belong to a Workspace in the Claude Console. The Workspace in which a request runs determines what that request can view: all of the batches created within that Workspace, together with their results. Visibility is therefore defined per Workspace and covers both the batch and the output it produced.